`widget-templates.md` is a reference file of the `build-mcp-app` skill, which belongs to the `mcp-server-dev` plugin in the GitHub repository anthropics/claude-plugins-official. It supplies minimal HTML scaffolds for the common shapes of MCP app widgets, meaning interactive UI rendered inline in chat. Its templates include a single-select picker, a confirm dialog and a progress bar for long-running jobs. The file's own instruction for using them is short: "Copy, fill in, ship."